A weather-station hobby network has an agent that turns sensor logs into charts. The agent needs to install libraries and reach the group's tool servers, but the developer would rather not choose open network access. He searches the agent's settings for a switch.

In Claude Managed Agents, the setting belongs to the cloud environment, under `config.networking`. With the Ruby SDK, `type: "limited"` selects limited networking, `allow_package_managers: true` allows package managers, and `allow_mcp_servers: true` allows MCP servers.

```ruby
environment = client.beta.environments.create(
  name: "station-charts",
  config: {
    type: "cloud",
    networking: {type: "limited", allow_package_managers: true, allow_mcp_servers: true}
  }
)
```

The `networking` hash sits inside `config`, beside `type: "cloud"`, so there are two `type` keys at different levels. Sessions use this environment when `client.beta.sessions.create` receives `environment_id: environment.id`.